**Q: I work with screenshots of financial tables and get tired of spelling out which row and column I mean. Can I just mark the cells and ask Claude about "these"?**

Yes. You can highlight specific parts of an image and have your text question refer to them. The Claude Cookbook notebook "Best practices for using vision with Claude" (May 8, 2024), whose Python code calls `claude-opus-5-5`, demonstrates this with a table image sent alongside the text "What's the difference between these two numbers?" The question named neither figure. Claude identified them as North America's net sales for the twelve months ended December 31, 2023 ($352,828) and December 31, 2022 ($315,880), and computed a difference of $36,948.